To link their AI spending to appropriated funds, government program offices buy usage in fixed increments under a hard not-to-exceed cap. For seats, they choose between the standard kind and tiers of their own design that set limits on spend and on models. Anthropic presented this model, under the heading "Billing that fits appropriations," as part of Claude for Government in its July 7, 2026 announcement.